**Q: I type things like "fix the login bug" into Claude Code and then spend a few messages steering it. What should I be writing instead?**

Name the file, describe the symptom, and say what "fixed" looks like. Those details give Claude information it doesn't already have, and supplying them up front usually saves a round of corrections. The login request could become:

```text
users report login fails after the session times out. look at token refresh in src/auth/, write a failing test that reproduces it, then fix it
```

State your preferences early as well. When two approaches are both reasonable, Claude can't tell from the code which one you want, so say so if you care. Ending a calendar-widget request with "no new libraries" is an example of that kind of instruction.